Grant Guardian, the Patrick J. McGovern Foundation's tool for reviewing nonprofit finances with Claude, lets each funder configure evaluation parameters to fit its grant-making philosophy. The foundation's Claude Enterprise case study gives one example: a funder focused on supporting emerging organizations can adjust the settings so that newer nonprofits with shorter financial histories aren't automatically flagged as high-risk.